Once every few seconds, a board-game publisher's rulebook checker asks whether the agent has anything new. Designers would prefer to watch the feedback appear as it is produced.

Claude Managed Agents streams a session's events over SSE (server-sent events), and the Java pattern has three steps. Open `streamStreaming(session.id())` in try-with-resources. Send the user message inside that block, since the stream delivers only events that occur after it opens. Then iterate with a plain `for` loop, which requires Java SDK 3.3.0 or later.

```java
try (var stream = client.beta().sessions().events().streamStreaming(session.id())) {
    client.beta().sessions().events().send(session.id(), EventSendParams.builder()
        .addEvent(BetaManagedAgentsUserMessageEventParams.builder()
            .addTextContent("Find contradictions in the rulebook")
            .build())
        .build());

    for (var event : stream) {
        if (event.isAgentMessage()) {
            event.asAgentMessage().content().forEach(block -> block.text().ifPresent(textBlock -> System.out.print(textBlock.text())));
        } else if (event.isSessionStatusIdle()) {
            if (!event.asSessionStatusIdle().stopReason().isRequiresAction()) break;
        } else if (event.isSessionStatusTerminated()) {
            break;
        }
    }
}
```

A `requires_action` idle means the session awaits the client, so the loop continues.